Omar wants a few personal rules for how Claude Code's automatic command review behaves, but his company already deploys its own. He's unsure where his belong and whether one set will wipe out the other.

The setting is `autoMode`, which customizes the classifier that blocks or allows actions in auto mode. It goes in user settings (`~/.claude/settings.json`) or in managed settings. Its value is an object with four arrays of prose rules, named `environment`, `allow`, `soft_deny` and `hard_deny`, plus a Boolean called `classifyAllShell`. Left unset, the classifier uses only its built-in rules.

When user and managed settings both set the same array, Claude Code concatenates the entries, so Omar's rules join his company's. He should put `"$defaults"` in each array he sets, because omitting it can replace the built-in rules.